An office manager at a small architecture studio keeps a sheet of the software that staff use. Several architects want to link their voice recorder accounts to Claude, and she wants to write down exactly which operations that connection adds.

The answer is on the Claude marketplace page for the Plaud plugin, which connects a user's Plaud AI voice recordings to Claude. The page lists the plugin's tools, meaning the named operations that it provides. There are five:

```
list_files
get_file
get_note
get_transcript
get_current_user
```

One name begins with `list` and the other four begin with `get`. She can copy these five names into her sheet as written. For a plain description beside them, the Plaud listing says that users can browse their recording library, read transcripts, get AI summaries, extract action items and draft follow-up emails through natural conversation.